**Q: With the Claude Agent SDK, I put a user's typed "Other" text into `response` and their remaining picks into `answers`. Claude acted as if the picks never arrived. Why?**

Setting `response` changes what Claude sees. When that field is present in your reply to an `AskUserQuestion` call, Claude gets "The user responded: …" instead of the per-question answer list, so the selections in `answers` aren't presented as that list.

Free text that answers one question belongs in `answers[question]`, keyed by the question text like any selected label:

```json
{
  "How should I format the output?": "A short bulleted list",
  "Which sections should I include?": ["Introduction", "Conclusion"]
}
```

Reserve `response` for a user who dismisses the question card and types a general reply unrelated to any specific question.